One slow call among several creates a timing problem on the Claude API, because the results of all tools requested in a response are returned together in one `user` message. There is a way to send that message before the slow call's outcome is known: the slow call is represented by a running result, and a later message delivers its outcome. This arrangement applies when the tools are async tools.